Several keys turn up in a Java tool definition without the developer having typed them, because the Claude API's Java SDK builds the definition from the input class for the tool runner (beta). Take a class `CalculateSum` that declares `public double a` and `public double b`. Its schema shows `"type": "number"` for each field, `"required": ["a", "b"]` and `"additionalProperties": false`. Outside `input_schema`, at the top level of the definition, the SDK also enables strict tool use by adding `"strict": true`.